**Do the Claude API's preserved-thinking diagnosis and `prefix_diff.py` name problems the same way?**

Yes. When Claude's earlier `thinking` blocks are replayed, the Claude API's prefix check verifies that the conversation before each block is unchanged. A failure is a prefix break, and its cause gets a `pattern` word such as `system_rerendered` or `tool_set_changed`. The API's diagnosis header and the `prefix_diff.py` diff script use the same words, so a label from one means the same thing in the other.

The script adds two things. Its attribution lines point at the spot that changed, for example `system[i] changed at char N`. Its `--scan` option reports leads in your code, such as time reads near a prompt builder. Those leads are heuristics that tell you where to look.